**An Owner gave me a new connect token for the correct Claude Enterprise MCP tunnel. How do I get it into my Helm install?**

Store it in a new Kubernetes Secret and point your values at that Secret. Begin by recording the old Secret's name from `tunnel.connectTokenSecret`. Then run this and enter the token at the prompt:

```bash
(
  printf 'Connect token: '; read -rs TOKEN; echo
  [ -n "$TOKEN" ] && printf %s "$TOKEN" |
    kubectl -n mcp-tunnel create secret generic "tunnel-connect-$(date +%Y%m%d%H%M)" \
      --from-file=connect-token=/dev/stdin
)
```

The Secret's name ends in a timestamp, and `kubectl` prints it. Set `tunnel.connectTokenSecret` to that printed name. If your install uses a name other than `mcp-tunnel`, substitute it in the command.